A law-library publisher's citation-checking agent shows `active` again, but the multi-stage job on volume twelve hasn't advanced. The developer considers leaving it until Monday in case it picks up by itself.

It won't. On a self-hosted Claude Managed Agents server, a workflow run that paused together with its agent remains paused after the agent is unpaused. Waiting also has a cost, because the paused time counts toward the run's time limit. A run that hits its limit ends, and a run ending after the unpause can make the agent start a turn with no message.

To continue, the developer sends a message to the session that owns the run and asks the agent to resume it, for example: "Please resume the citation-checking run for volume twelve." Every paused run that should go on needs such a message to its own session.